**Q: I added a `multiagent` block to my agent config. Anything else I should know before running it?**

Check the shape first. In Claude Managed Agents (beta), multi-agent coordination is configured on the agent like this, with your subagent definitions in place of the `...`:

```
multiagent: {type: "multiagent_20261001", subagents: {...}, workflows: {type: "enabled"}}
```

The block goes together with a system-prompt line for runs, which says when to start a workflow run, so add that line to the agent's system prompt if it is missing.

Once sessions are running, expect two concepts that come with coordinating several agents: session threads and cross-posted tool confirmations. Your client should be ready to handle both. For an agent that already exists, apply the config as an update instead of creating a new agent.